`agent_with_overrides` is a form of the `agent` field used when creating a Claude Managed Agents session. It lets that session override `model`, `system` and `tools`, and the override applies to that session only. Those three settings otherwise belong to the agent object, where they are given at creation, for example through `client.beta.agents.create` in the TypeScript SDK. The session still needs an agent that already exists.